After a warehouse scanner outage, a shift supervisor named Devon has to write up what went wrong for the rest of the company. The week before, he wrote a progress note for senior managers. He would like to know whether one Claude skill covers both kinds of writing.

The internal-comms skill in Anthropic's anthropics/skills repository on GitHub is meant for both. Its description tells Claude to use the skill whenever it is asked to write some sort of internal communications. The kinds it lists are 3P updates (Progress, Plans, Problems), company newsletters, FAQ responses, status reports, leadership updates, project updates and incident reports. Devon's outage write-up is an incident report and his note to managers is a leadership update, so either request is one for which the skill's description directs Claude to use it.